**Getting `Invalid auth token · Fix external auth token` in Claude Code. Is my token expired?**

This message is about the characters in the token, not its expiry. Claude Code found that the bearer token supplied through `ANTHROPIC_AUTH_TOKEN` or `CLAUDE_CODE_OAUTH_TOKEN` contains something an HTTP header can't carry: a line break, a NUL byte, or a character above `U+00FF` such as a curly quote or zero-width space. It stopped the request before anything was sent. Read the description that follows the second `·` to see the problem and its position, then set that variable again, retyping around that position. Claude Code makes this check for requests to the Claude API directly or through an LLM gateway, not on providers such as Amazon Bedrock.